Wen, a backend developer, saved a code-review routine in Claude's desktop app. Later she opens a terminal, starts coding, and finds the same routine available there, although she never copied anything over.

This is expected with Claude Desktop on third-party (3P) in version 20.24353.0 or later. Claude Code 2.1.359 or later, running in a terminal, also loads the user's skills and plugins from Claude Desktop. The condition is that Claude Code uses the same model provider and account.

Connectors can carry over as well. Unless the organization uses the Enterprise Admin Console, Claude Code can also load the remote managed MCP servers that the administrator provides. An administrator who doesn't want any of this in the terminal sets `syncClaudeAiSkills` and `syncClaudeAiPlugins` to `false` and `disableClaudeAiConnectors` to `true` in Claude Code managed settings.